**The 200-gene spot filter for Visium data**

Spots with an `n_genes_by_counts` value of 200 or less are dropped before any spatial model is trained in the bio-research plugin's scvi-tools skill from Anthropic. The filter follows loading with `sc.read_visium` and a call to `sc.pp.calculate_qc_metrics`, and afterward the counts are stored in a layer named `counts`. The resolVI workflow and the DestVI workflow share this preparation; in DestVI the object is called `adata_spatial`:

```python
adata_spatial = sc.read_visium("spaceranger_output/")

sc.pp.calculate_qc_metrics(adata_spatial, inplace=True)
adata_spatial = adata_spatial[adata_spatial.obs['n_genes_by_counts'] > 200].copy()

adata_spatial.layers["counts"] = adata_spatial.X.copy()
```